**A teammate says Claude Sonnet 5.6 is "more compatible" with other models' reasoning than Claude Sonnet 5.5, full stop. Is that the whole story?**

Only half of it, because the answer depends on direction. Inbound, your teammate is right: Claude Sonnet 5.6 reads thinking blocks (the reasoning portions of earlier responses) from Claude Opus 5.5 and Claude Opus 5, which Claude Sonnet 5.5 can't read.

Outbound, the newer model is more limited. Blocks written by Claude Sonnet 5.5 carry over to several other models. Blocks written by Claude Sonnet 5.6 carry over to Claude Opus 5.6 alone, and the API drops them from requests to other models. So Claude Sonnet 5.6 takes in reasoning from more models and hands it on to fewer.